Halfway through building a beekeeping logbook that should recall each hive's history, a hobbyist developer receives a reply asking to open a file and isn't sure what to send back.

This is how the Claude API memory tool works on Claude 4 and later models. Claude requests a memory operation in a `tool_use` block:

```json
{
  "type": "tool_use",
  "id": "toolu_01D5E6F7G8H9I0J1K2L3M4N5",
  "name": "memory",
  "input": {"command": "view", "path": "/memories/hive_notes.xml"}
}
```

The application runs that operation against storage it controls, then answers with a `tool_result` block. Its `tool_use_id` repeats the `id` of the request exactly, and `content` carries the outcome:

```json
{
  "type": "tool_result",
  "tool_use_id": "toolu_01D5E6F7G8H9I0J1K2L3M4N5",
  "content": "Here's the content of /memories/hive_notes.xml with line numbers:\n     1\t<hives>\n..."
}
```

After adding that block, the application sends the conversation back so Claude can continue the task.